Farah's team shares a repository that turns on a linting plugin for everyone who uses Claude Code in it. She finds it distracting, but her teammates rely on it, and she doesn't want to take it away from them.

Claude Code asks about exactly this. When she chooses **Uninstall** for a plugin that the repository's `.claude/settings.json` enables, either from the **Installed** tab of `/plugin` or with `/plugin uninstall`, it offers two options:

* **Disable for me** writes `false` for the plugin in her `.claude/settings.local.json` and leaves it installed for the project.
* **Uninstall for everyone** removes the plugin from the shared `.claude/settings.json`.

Farah picks **Disable for me**, so the plugin is off for her and remains in place for the project. If the team later agrees to drop it, **Uninstall for everyone** is the choice that edits the shared file.